**OpenTelemetry system properties in the Anthropic Java SDK**

`anthropic.openTelemetry`, `anthropic.openTelemetryTracesContentMode` and `anthropic.openTelemetryTracesMaxContentBytes` are Java system properties that configure OpenTelemetry tracing in the Anthropic Java SDK. They take precedence over the environment variables. When a setting is supplied both as one of these system properties and through the environment, the value in the system property is the one that applies.